**`prompt` and `options` in a Claude Agent SDK `query` call**

`prompt` and `options` are the two inputs given to `query`, the function that starts an agent in the Claude Agent SDK for Python and TypeScript. `prompt` states what you want Claude to do. `options` holds the agent's configuration, such as which tools are pre-approved. Claude works out which tools to use from the task written in `prompt`.

```python
query(
    prompt="Review utils.py for bugs that would cause crashes. Fix any issues you find.",
    options=ClaudeAgentOptions(
        allowed_tools=["Read", "Glob"],
        permission_mode="acceptEdits",
    ),
)
```